Group mappings, the **New members start here** mark, and the people still seated on a tier are the three things that an organization's owners move before that seat tier is set to 0 in Claude for government. This applies when the organization uses the tier. The tenant administrator first gives the organization enough seats on another tier, which becomes the destination for all three.